**Claude Code warning: "Denying Bash also turns off the PowerShell tool"**

This warning means the whole Bash tool was removed, for example by `--disallowedTools Bash` or by a bare `Bash` or `Bash(*)` deny rule in a settings file. On Windows with Git Bash installed, that also disables the PowerShell tool, and the session starts with no shell tool.

```text
Denying Bash also turns off the PowerShell tool, so Claude has neither. To use PowerShell, set CLAUDE_CODE_USE_POWERSHELL_TOOL=1.
```

Non-interactive mode with text output prints it on stderr at startup. An interactive session, from v2.1.305, writes it only to the debug log.